A prompt cache that is invalidated on every single turn of a desktop agent may be the result of a sliding window that discards one image per turn. The fix in a Claude API computer use loop is to let screenshots accumulate and then prune a group of them, for instance once per 25 turns with the latest three kept. Screenshots too large for the stricter dimension limit, which applies above 20 images per request, need more frequent pruning so that the total never passes 20. Pruning is the advised method only for models without preserved thinking.